**When my browsing agent racks up a huge bill on one question, I tell myself it at least got the answer. Fair?**

Not always. In Anthropic's comparison on 10 BrowseComp browsing problems, Claude Fable 5 working alone was right in 68 of 70 runs, yet its single most expensive run cost $84 USD and gave a wrong answer.

The alternative setup, a Claude Fable 5 orchestrator delegating to one Claude Sonnet 5 worker, peaked at $42 USD across its 50 runs, within a measurement band of about 20%. Its perfect accuracy is not evidence of an advantage: the 10 problems were chosen as ones where all five delegated runs were right, and those same runs supply the cost figures.